PHP projects get a reply from Claude on Amazon Bedrock's `bedrock-mantle` endpoint in three steps: install the packages with `composer require anthropic-ai/sdk aws/aws-sdk-php`, construct a client for an AWS region, and create a message. The client class for Claude in Amazon Bedrock is `MantleClient`, imported as `Anthropic\Bedrock\MantleClient`. Below, Claude Opus 5.5 answers in `us-east-1`, and the script echoes the first text block.

```php
use Anthropic\Bedrock\MantleClient;

$client = new MantleClient(awsRegion: 'us-east-1');

$message = $client->messages->create(
    model: 'anthropic.claude-opus-5-5',
    maxTokens: 1024,
    messages: [
        ['role' => 'user', 'content' => 'Suggest a title for a travel blog.'],
    ],
);

echo array_find($message->content, fn ($block) => $block->type === 'text')->text;
```